**When Claude should perform the task on a computer itself**

Some jobs need more than written instructions or a generated script: someone has to operate the desktop and do the work. Claude can take that role, controlling a computer much as a person does and acting directly inside the desktop environment. The feature that moves Claude from producing text about a task to actually performing it is called computer use. For security, give it an isolated environment to work in every time.